A developer who wants cron-scheduled Claude Managed Agents (beta) runs on a self-hosted environment to use a memory store should make that attachment with the API or an SDK. The combination is supported, with an SDK worker required. The one place where the option is missing for self-hosted environments is the deployment form in the Console.